The org-diversity invariant is a structural rule of the Model Context Protocol (MCP) Governance Working Group: no more than 2 Leads may come from any single organisation. Maintaining it throughout the term is one of the group's six-month success criteria, which the charter dates by 2027 Q2 on the assumption of approval in November 2026. The rule is also enforced at the time a new Lead is selected.